**Two Python scripts, same keyword. The one using a Pydantic class with `output_format` runs, and the one using a dict crashes. What gives?**

From v1.0 on, the Anthropic Python SDK handles `output_format` according to what you pass it.

A Pydantic model, given as `output_format=Model` to `parse()` or `stream()`, still works unchanged and needs no beta header. The SDK sends it to the Claude API as `output_config`, the current home for a structured outputs schema.

A schema dictionary, given as `output_format={...}`, raises a `TypeError`. That is your crash. Pass the dictionary-based schema through `output_config` instead, where `output_config.format` holds the JSON output format. The Pydantic script can stay exactly as it is.